# Questions and answers: reading an MCP Filesystem Server entry

Claude Desktop starts local Model Context Protocol (MCP) servers from entries in `claude_desktop_config.json`. This is the macOS entry for the Filesystem Server:

```json
{
  "mcpServers": {
    "filesystem": {
      "command": "npx",
      "args": [
        "-y",
        "@modelcontextprotocol/server-filesystem@2.4.1",
        "/Users/username/Desktop",
        "/Users/username/Downloads"
      ]
    }
  }
}
```

**Can it be pasted unchanged?**
No. Both occurrences of `username` must be replaced with your actual computer username.

**Where does the name shown in Claude Desktop come from?**
It comes from the key `"filesystem"`, which is a friendly name for the server.

**What actually runs the server?**
The npx tool that belongs to Node.js does, as set by `"command": "npx"`.

**Why is `"-y"` the first argument?**
It automatically confirms the installation of the server package.

**What does `@2.4.1` at the end of the package name do?**
It pins the package to one exact version. An exact version should always be specified for the Filesystem Server.

**How is the version chosen, and when does it change?**
The npm page for `@modelcontextprotocol/server-filesystem` shows the current version. Update the pin when a security fix is released.

**Does the pin also fix the versions of the packages that the server depends on?**
It does not. The pin applies to the Filesystem Server package and doesn't cover that package's dependencies.

**What are the two paths for?**
They are the directories the server is allowed to access. Because the server has your account's permissions, include only directories you are comfortable with Claude reading and modifying.